"Working..." is all that a budgeting app shows while Claude calculates a loan payoff schedule by running code. The developer wants two panes instead, one for Claude's commentary and one for the actions it takes, and has been trying to split a single string with regular expressions.

No such parsing is needed, because a Claude API response that uses the code execution tool already separates them. The tool lets Claude run code in a sandboxed container on Anthropic's infrastructure, and its response is a sequence of interleaved text and tool result blocks:

- `text` blocks hold Claude's explanation.
- `server_tool_use` blocks show what Claude is doing.

Walk through the blocks in order, sending `text` to the commentary pane and `server_tool_use` to the activity pane. Result blocks such as `bash_code_execution_tool_result` are mixed into the same sequence and carry the output.